`BetaManagedAgentsMemoryToolConfigParams` is a configuration override for a specific memory tool in the Managed Agents API on Amazon Bedrock. Its `name` field says which memory tool the entry configures, and each tool can have at most one entry. Its `type` field is optional, but when it is present it must equal `name`. This entry includes both fields with matching values:

```json
{
  "type": "memory_read",
  "name": "memory_read"
}
```